**Worked example: one order under tinyshop's rules**

This example follows an imagined order through the rules in `RULES.md` for tinyshop, the made-up shop service in the `pr_review` example data of Anthropic's claude-cookbooks repository.

A customer has two line items for the same product, with quantities 2 and 3. If the lines are merged, the quantity must come to 5, since merging line items never loses quantity. Nothing done to this order may alter any other order, because each order owns its data.

The customer applies a coupon. A customer may use a coupon at most once whatever the letter case, so typing the same code again in lower case does not earn a second use. An expired coupon would be refused. Tax is then charged once, on the goods after discounts. Amounts are whole cents, and a fraction of a cent rounds half up, so a computed 212.5 cents becomes 213.

Suppose 4000 cents are captured and the status moves from open to paid. That change writes exactly one audit entry, naming who did it.

Later the customer tries to issue a refund. Only staff and admins may refund, so the action is forbidden, and the API rule answers a forbidden action with 403. Reading another customer's order is off limits too, as customers read only their own.

A staff member refunds 3000 cents. A further refund of 1500 cents must not go through, because an order's refunds never add up to more than was captured, and only 1000 cents remain. Should the staff member name an order id that does not exist, the answer is 404. Bad input answers 400 and missing stock 409, and none of these cases ever answers 500.